**Background work and full control in Claude Code computer use**

Computer use is the Claude Code CLI feature that lets Claude open apps, click, type and see the screen of a Mac. It needs macOS 14 or later and an interactive session. Pro, Max and Ultra plans include it. Team and Enterprise plans have it in public beta, where Claude Code v2.1.336 or later is required and an Owner must turn it on for the organization.

Claude works on the screen in one of two ways. With macOS 15 or later and Claude Code v2.1.340 or later, it works in the background and the Mac stays usable. On an older macOS or Claude Code version, Claude takes full control of the screen while it works.

A background task sometimes needs the whole screen. Claude then asks to take full control, unless an approval you gave earlier still applies. To let it take over without asking, open the settings:

```text
/config
```

Change **How Claude uses the apps you allow** to **Full control**.

Under full control, Claude Code hides the other visible apps so that Claude interacts only with the ones you approved. They come back automatically when Claude finishes the turn. The terminal window is an exception: it stays visible so you can watch the session, yet it is left out of the screenshots. Claude therefore never sees the terminal, and prompts displayed in your session can't feed back into the model.

Pressing `Esc` in the terminal stops Claude. During full control, `Esc` also works from inside an approved app. If Claude keeps working after that, press `Ctrl+C` in the terminal.